Existing enrollment in an Anthropic access program can be a conflict, since certain programs can't be held together with the beta safeguards program for Claude customers. The way to handle this is to list the programs that the company's organizations use and give that list to Anthropic support or to the company's Anthropic account team. The Cyber Verification Program poses no such conflict, because it can be used alongside Enterprise Frontier Safeguards (EFS).